**Briefing: the Convex plugin for Claude Code**

The Claude plugin marketplace on claude.com carries a plugin named Convex. It is the official Convex plugin for Claude Code, and the listing names Convex as its maker. The listing also links to the plugin's source, and it showed 1,365 installs when this briefing was written.

*What the plugin contains.* Four components come bundled together:

1. Convex skills.
2. A subagent, meaning a helper agent with its own job, called `convex-expert`. Its job is writing code.
3. A monitor for runtime errors, which are errors that occur while code is running.
4. MCP access, where MCP stands for Model Context Protocol.

*What the plugin covers.* According to its marketplace listing, the plugin is meant for seven areas of work: backend development, schema design, real-time features, auth, file storage, scheduled jobs, and AI agents.

*How the two lists relate.* The first list describes the parts that a Claude Code user receives with the plugin, and the second describes the kinds of development that the listing says those parts serve. Of the four components, `convex-expert` is the one that the listing identifies by name and ties to code-writing, while the monitor is the one concerned with errors at runtime.